**Q: Security engineer here, reviewing self-hosted Claude Managed Agents. When an MCP call reaches our gateway, is there any proof of which agent made it, or only that it came from the server?**

Per-agent proof is available through the agent identity feature. The server can sign a short-lived JSON Web Token (JWT) that names the agent, and it sends that token along with the agent's MCP calls. Your gateway acts as the receiver, a role that an MCP server can also fill. It validates the token against public keys that you publish, so it learns which agent is calling. From there it can grant each agent its own access. Configure the receiver to accept an agent's tokens before that agent starts sending them, because its calls can fail otherwise.